**What makes a Claude Code plugin easier to maintain over time?**

According to the `component-patterns.md` reference in the plugin-structure skill (part of the plugin-dev plugin in anthropics/claude-plugins-official), maintainability rests on three habits. Use consistent patterns, meaning the same structure throughout the plugin. Minimize nesting so that directory depth stays manageable. Use conventions, which the reference defines as following community standards. As an illustration of the first habit, a plugin that groups its scripts by purpose, with folders such as `build/`, `test/` and `deploy/`, would keep to that scheme and not switch to another one partway through.